"Sealed Safety Data" names the prompts, responses, and model reasoning that Enterprise Frontier Safeguards (EFS), currently in beta, stores encrypted in Anthropic's format. It's intended for automated safety monitoring. Owning the bucket doesn't give you a way in: your team can't read Sealed Safety Data even when it sits in your own cloud storage. For a readable copy of a prompt and response, EFS has a separate category called Transcripts.